**The token economics of Claude Skills**

A Skill packages instructions, code and resources for a task such as building spreadsheets. On the beta Claude API, Skills use progressive disclosure: Claude first sees a short summary of each skill and loads the full instructions only when the skill is relevant. The figures here come from the Claude Cookbook Skills tutorial of October 14, 2025.

Five pieces of metadata describe every skill. `skill_id` is its unique identifier, such as "xlsx" or "pptx". `version` is a version number or "latest". `name` is a human-readable label, `description` says what the skill does, and `directory` is its folder structure. Of these, the name and description are what an unused skill costs in tokens.

| Approach | Token cost | Performance |
|---|---|---|
| Instructions written into the prompt | 5,000-10,000 per request | Variable quality |
| Skill, metadata only | Minimal | Expert-level |
| Skill, fully loaded | About 5,000, when the skill is used | Expert-level |

One consequence is that a request can list several skills without swelling the prompt. Until a skill is actually put to work, it contributes nothing beyond its name and description.

Consider creating a formatted Excel file. Spelling out all the Excel features in advance would consume about 8,000 tokens. With the Excel skill, the request begins with minimal metadata overhead, and roughly 5,000 tokens arrive only if the skill is invoked. The tutorial cites a 98% saving, and that number describes the initial context alone. After a skill is used, its full instructions are loaded and the request pays for them.